# Projects in Claude Code: the basic model

A project in Claude Code is a single ongoing conversation in which Claude coordinates a stream of related work. You describe what needs doing, and Claude starts a thread for each task. The threads run as parallel cloud sessions that share repositories, instructions, and memory.

Projects are in public beta on the Pro, Max, Ultra, Team, and Enterprise plans. The **Projects** item sits in the sidebar at claude.ai/code and in the Code tab of the desktop app. When it doesn't appear there, it may be under the **More** menu or among the tabs in **Your library**.

## Threads

A thread is a separate session that does one piece of work. By default it is a cloud session, and it runs on your own computer only if you let Claude place it there. Cloud threads carry on after you shut your laptop, and you can check on threads and steer them from your phone.

## Shared instructions

Each new thread begins with the project's instructions. A rule such as which branch to target therefore has to be stated only once, and every thread started afterwards receives it.

## Classic projects are a different thing

The word "project" also has an older meaning in Claude's apps. Classic projects are the earlier kind, found in claude.ai chat and Cowork. A classic project groups conversations and reference files, but it has no threads. Someone who wants Claude to take incoming tasks and run them in parallel needs the newer Projects feature, since a classic project doesn't start threads at all.